An error in Sources & Uses that surfaces only after the returns have been built forces rework everywhere in a Leveraged Buyout (LBO) model, since later parts rest on earlier ones. To avoid this, Claude is told not to construct the whole model and present it at the end. Each section is finished, shown to the user, put through its verification checks, and confirmed by the user before the next begins. That step-by-step workflow is a core principle of lbo-model, a skill in the model-builder agent plugin of Anthropic's GitHub repository anthropics/financial-services.